To have Claude drive the entire setup of a browser research analyst, run `claude "walk me through setting up the Chat SDK and Claude Managed Agents"` from the `managed-agents/chat-sdk` directory of the anthropics/claude-quickstarts repository. Claude follows the project's `skill.md`. Two prerequisites apply: a Node version of 22.9 or later, and Anthropic auth in the form of either an API key or `ant auth login` run once. These are the requirements of the Chat SDK × Claude Managed Agents quickstart.